**A pricing puzzle: three base prices, one cache-hit price on Claude models**

Claude Fable 5.2 and Mythos 5.2 charge $8 per million tokens (MTok) of base input. Claude Opus 5.6 and Opus 5.5 charge $4, and Claude Sonnet 5 charges $2. A prompt cache hit, meaning tokens read from an already cached prefix, costs $0.20/MTok on all five. How?

The answer is that the cache-read multiplier is not the same everywhere:

- $8 × 0.025 = $0.20. The 0.025x rate covers Fable 5.2, Mythos 5.2, Fable 5.1 and Mythos 5.1.
- $4 × 0.05 = $0.20. The 0.05x rate covers Opus 5.6, Opus 5.5, Sonnet 5.6 and Sonnet 5.5.
- $2 × 0.1 = $0.20. The standard 0.1x rate covers all remaining models, among them Fable 5, Mythos 5, Opus 5, Sonnet 5 and the Haiku models.

Writes follow a simpler rule. Storing a prefix for 5 minutes costs 1.25 times base input, and storing it for 1 hour costs 2 times. Claude Sonnet 4.6 illustrates every category: $3 base input, $3.75 for 5-minute writes, $6 for 1-hour writes and $0.30 for hits and refreshes.

Claude Haiku 5.5 adds a twist, because its prices depend on prompt length and rise fivefold above 100,000 tokens.

| Claude Haiku 5.5, per MTok | Up to 100,000 tokens | Over 100,000 tokens |
|---|---|---|
| Base input | $0.10 | $0.50 |
| 5-minute writes | $0.125 | $0.625 |
| 1-hour writes | $0.20 | $1 |
| Hits and refreshes | $0.01 | $0.05 |
| Output | $0.50 | $2.50 |

The hit price is one tenth of base input in both columns.